Migrations that were formerly too costly to justify deserve another look, on the argument that AI models are increasingly efficient at four tasks: reading old code, documenting it, writing missing tests, and making sure a migration or rewrite passes those tests. Where a legacy system cannot be rebuilt, the advice is isolation, close monitoring and a set date for replacement. Both points are Michael Moore's, from Anthropic's December 2026 article "Seven security projects for defenders to start now."